"Prompt engineering techniques" is the third module in the Claude Academy course "Claude with Google Cloud's Vertex AI". After an opening lesson on prompt engineering, it teaches four techniques, one lesson each: being clear and direct, being specific, structuring prompts with XML tags, and providing examples. A quiz on prompt engineering techniques comes at the end of the module.